Guaranteeing a tool call costs the reasoning that might have come before it. In the Claude Messages API, a request that compels Claude to call a tool gets a response whose first content is the call, with no thinking included. Setting `thinking` to `{"type": "adaptive"}`, which normally lets Claude decide whether to reason, doesn't change this result. Some models don't permit it at all and reject the forced call. The parameter behind this behavior is `tool_choice`.